`ANTHROPIC_AUTH_TOKEN` is one of three places where the Anthropic Go SDK can find credentials when a client is created without options. The other two are the `ANTHROPIC_API_KEY` environment variable and a profile produced by the CLI command `ant auth login`. Any of them lets a Go program reach Claude Managed Agents with this line, which passes no key:

```go
client := anthropic.NewClient()
```